**Is there an API call that gives me every role defined in my Anthropic org?**

I'm putting together an internal admin tool and want to see which role-based access control (RBAC) roles we have. Can the Claude API return them?

**Answer:** It can, if your organization is a Claude Enterprise organization. The List RBAC Roles endpoint, part of the Claude API's beta organization API, is:

```
GET /v1/organizations/rbac_roles
```

That request lists the RBAC Roles in the organization. Check your organization type before you write the tool, because the RBAC Roles API is available to Claude Enterprise organizations only.